A `400` error comes back each time a Go developer at a ticket-resale site saves a venue API's secret to her self-hosted Claude Managed Agents server. The error names a field in the network settings of the credential.

She is creating an environment variable credential, which lets an agent's commands call a service while the sandbox holds only a placeholder. A self-hosted server adds rules of its own for these credentials and refuses a request that breaks one with a `400` error naming the field.

One rule has two parts. First, `networking` must have the type `limited`. Second, every host in `allowed_hosts` must also be on the server's `egress.allowed_hostnames` list, so she checks that the venue's host is there.

In Go and C#, the fields are `Networking` and `AllowedHosts`. Java and PHP use `networking` and `allowedHosts`.